# Worked Example: An Order Widget Built on `@modelcontextprotocol/ext-apps`

Suppose an MCP app widget, an interactive interface rendered in a chat iframe, lists orders and offers three buttons: details, select and export. Each maps to one call documented by the `build-mcp-app` skill in Anthropic's `mcp-server-dev` plugin.

First comes the `App` object. Its three arguments are the name and version info, the capabilities, and the options. The name "MyWidget" is a placeholder.

```js
const app = new App(
  { name: "MyWidget", version: "1.0.0" },
  {},
  { autoResize: true },
);
```

**Details.** Looking up one order needs none of Claude's reasoning, so the widget skips Claude and calls the MCP server's tool itself. `app.callServerTool({ name, arguments })` returns the tool result, and it would serve equally for pagination or a refresh.

```js
const result = await app.callServerTool({
  name: "fetch_order_details",
  arguments: { orderId: "1234" },
});
```

**Select.** Choosing an order should become a conversation turn. `app.sendMessage({ role, content })` injects a visible message, to which Claude responds. Because the widget is speaking for the user, the role is `"user"`.

```js
app.sendMessage({
  role: "user",
  content: [{ type: "text", text: "User selected order #1234" }],
});
```

**Export.** A plain `<a download>` link is blocked by the iframe sandbox, so the host mediates the download through `app.downloadFile({ name, mimeType, content })`. The `content` value has to be a base64 string, which explains the encoding on the last property.

```js
const csv = rows.map((r) => Object.values(r).join(",")).join("\n");
app.downloadFile({
  name: "export.csv",
  mimeType: "text/csv",
  content: btoa(unescape(encodeURIComponent(csv))),
});
```